The orla-recipe-bill-vs-contract skill checks supplier bills against what was agreed in the contract, and it does this before the bills are paid. Among its checks are unit prices, which it compares with the contract prices and any price review clause. It also examines extra charges and the arithmetic of lines and tax. The skill comes with the Orla Finance Ai Recipes plugin on the Claude marketplace.